Sending only one status value gives an incomplete picture of which end customers Anthropic has acted against on Claude Platform. Profiles under a ban and profiles that have open actions but no ban carry different statuses, so a complete list of user profiles with an open enforcement action needs `enforcement_status[]=restricted` together with `enforcement_status[]=banned`. Don't assume that a profile was cleared when it stops appearing in this filtered list: showing no open action is one cause, and deletion of the profile is the other.